**Am I stuck with the first version I picked until its scan finishes?**

*Mid-setup on a Claude Plugins API release pipeline, and the content scan is still `processing`. I'd rather go with a different version now.*

You can switch while the scan is `processing`, with one restriction: don't do it by uploading the same files. Whichever version you move to becomes the version you want served, so run the pipeline step **Check the scan of the version you want served** for it.

If the move involves an upload, remember that members can lose a plugin that isn't pinned yet. There is also a point to stop. When the newly uploaded version gets the same result and you have nothing more to change in the files, don't upload again. Contact support.